**Usage by Project in Claude Code is self-reported**

Usage by Project, which groups Claude Code usage under claude.ai Projects for Claude Enterprise organizations eligible for Project tags, is self-reported. Developers can choose the Project, and Anthropic doesn't check that their work belongs to it. Access to the Project also matters: when Claude Code sends a Project that the person can't open in claude.ai, their usage might be reported with no Project.